Before a Claude Messages API request can refer to your own Agent Skill, it needs a `skill_id` for it, and that ID comes back when the Skill is created. Starting from a local Skill directory, such as one for DCF analysis, Python code wraps the path in `files_from_dir` and uses the result's `id` in `container`. The SDK method that does the creation is `client.skills.create`.

```python
from anthropic.lib import files_from_dir

client = anthropic.Anthropic()
dcf_skill = client.skills.create(files=files_from_dir("/path/to/dcf_skill"))

container = {
    "skills": [{"type": "custom", "skill_id": dcf_skill.id, "version": "latest"}]
}
```